**Who can modify, deprecate, archive or remove an MCP extension**

Any Model Context Protocol (MCP) extension can be modified, deprecated, archived or removed by one project-wide group, even though each extension also has its own Extension Maintainers. That group is the Core Maintainers, whose power over all extensions comes from SEP-2133 and continues under SEP-3392, the Extension Lifecycle proposal created 2026-09-25. Their word is not final in every case, because each decision they make under SEP-3392 can be vetoed by the Lead Maintainers.